The engineering lead at a tutoring marketplace must recommend one way to screen messages between students and tutors: extend the existing pattern rules, train a classifier, or call a large language model (LLM). He wants criteria to put in the memo.

Seven indicators favor an LLM such as Claude over a traditional machine learning (ML) or rules-based approach to content moderation:

1. The team wants a cost-effective and rapid implementation.
2. It wants semantic understanding together with quick decisions.
3. It needs consistent policy decisions.
4. Its policies are likely to change over time.
5. It needs interpretable reasoning for its decisions.
6. It needs multilingual support without maintaining separate models.
7. It needs multimodal support, meaning text and images.

He checks the marketplace against each one. A small team, rules that are still being revised and tutors writing in several languages match the first, fourth and sixth.